A data analyst at a news organization is asked how often Claude searched the web, and she needs to find the exact field in the analytics data that holds the count.

In the Claude API's beta Analytics API, that count sits in the object `BetaAnalyticsServerToolUse`. Its field `web_search_requests` is a number, and it gives the number of web search requests made:

```
BetaAnalyticsServerToolUse object
  web_search_requests: number
```

When she writes the code that reads this object, she should use the field name exactly as `web_search_requests`, in lowercase with underscores, and treat its value as a numeric count of requests. That value is the figure she reports for web search requests.